After running `claude plugin init my-tool`, Jonas, a game developer, tries to call his new skill as `/my-tool:my-tool`, because he has read that Claude Code prefixes plugin skills with the plugin's name. That isn't the right command for this skill.

The scaffolded plugin lives in his personal skills directory, so its root skill at `~/.claude/skills/my-tool/SKILL.md` is also a personal skill. He invokes it by its plain name:

```text
/my-tool
```

The prefix applies to the skills he adds under `skills/` inside the plugin. A skill named `example` placed there is called like this:

```text
/my-tool:example
```

Location therefore decides the command: the root `SKILL.md` answers to `/my-tool`, and anything under the plugin's `skills/` folder carries `my-tool:` in front.